**`ANTHROPIC_ENVIRONMENT_KEY` is not the fix for a worker that exits**

The environment key appears in the error printed by a self-hosted Claude Managed Agents (beta) worker that has neither a usable work item secret nor that key. Such a worker exits and runs no tool calls. Do not add the key, which gives access to every session in the environment. Confirm two things instead: that the secret reaches the sandbox, and that the worker is new enough to run on it alone, because an older worker exits identically. The minimums are `ant` CLI 1.32.0 (1.33.0 for memory stores), Python SDK 1.5.0, TypeScript SDK 0.125.0, and Go SDK 1.72.0.